An animation studio's render-farm helper has just run `uname -a` for Claude, while a web page fetch from the same reply is still waiting. The developer is tempted to attach a note like "here is the output" to the response.

That reply from the Claude API mixed a server tool (`web_fetch`, run by Anthropic) with a client tool (run by the studio's code). The follow-up is a user message made only of `tool_result` blocks, one for each client `tool_use` block:

```json
{"role": "user", "content": [{"type": "tool_result", "tool_use_id": "toolu_01PjgRJLbXrXEMZwDNYLnBqk", "content": "Linux demo-host 6.8.0-52-generic x86_64 GNU/Linux"}]}
```

The fetch gets no `tool_result`. Text added after the results tells the API that the assistant turn is over, leaving a directly called server tool unresolved, and the request fails with a 400 `invalid_request_error`. Answering only some of the `tool_use` IDs fails too. The `tools` array stays the same.